**Reporting an unknown room ID from a Python MCP tool**

A booking tool that receives an ID matching no room should tell Claude so and point it to the lookup tool, `find_available_rooms`. With version 2 of the MCP (Model Context Protocol) Python SDK, the function marked with `@mcp.tool()` tests the booking API's status code and raises an exception carrying that advice:

```python
@mcp.tool()
async def book_room(room_id: int, day: date, hour: int) -> dict[str, Any]:
    response = ...  # send the booking to the booking API
    if response.status_code == 404:
        raise ToolError(
            f"No room has the ID {room_id}. "
            "Call find_available_rooms to look up the room's ID."
        )
    ...
```

The exception is `ToolError`, and this import makes it available:

```python
from mcp.server.mcpserver.exceptions import ToolError
```